A team making a slide-deck generator is swapping Docker for another sandbox launcher. The quickest port copies the launch script's entire environment into each sandbox.

For self-hosted Claude Managed Agents (beta), that shortcut would leak a credential. The poller, `ant beta:worker poll --on-work`, sets `ANTHROPIC_ENVIRONMENT_KEY` for the spawn script that launches each session's sandbox. That key gives access to every session in the environment, and the agent's commands can read the worker's environment variables. The key stays on the host, while the worker inside authenticates with the work item's secret, which Anthropic issues per session.

The Docker version names exactly five variables:

```bash
exec docker run --rm \
  -e ANTHROPIC_SESSION_ID -e ANTHROPIC_WORK_ID \
  -e ANTHROPIC_ENVIRONMENT_ID -e ANTHROPIC_BASE_URL \
  -e ANTHROPIC_WORK_SECRET \
  -v "/host/outputs/$ANTHROPIC_SESSION_ID":/workspace \
  your-image
```

Whatever replaces `docker run` should pass these same five and nothing else from the script's environment.